**Decision guide: webview overlays in Zoom Apps SDK camera mode**

The Zoom plugin's guide to Layers API camera mode supports four decisions about an interactive overlay.

**Which mode fits?** Choose camera mode when the change belongs on one user's camera feed; everyone else in the meeting sees the overlay on that user's video. Immersive mode is the one that takes control of the whole meeting view.

**When is a webview the right tool?** `zoomSdk.drawWebView` renders the app's home URL off-screen. The guide recommends it for interactive overlays that are controlled from the sidebar app.

**How much of the frame should it cover?** It can fill the camera frame or occupy a portion. In this code, `rtWidth` and `rtHeight` hold the virtual camera frame's width and height.

```javascript
// Whole frame
await zoomSdk.drawWebView({
  x: 0, y: 0,
  width: rtWidth, height: rtHeight,
  zIndex: 2
});

// Bottom third
await zoomSdk.drawWebView({
  x: 0, y: rtHeight * 0.67,
  width: rtWidth, height: rtHeight * 0.33,
  zIndex: 2
});
```

**How is it changed or hidden?** To update the overlay, the sidebar instance of the app sends a command with `postMessage`, and the camera mode instance listens for `onMessage`. A call to `connect()` is not required.

```javascript
// Sidebar
zoomSdk.postMessage({ command: 'show-nametag', name: 'John' });

// Camera mode instance
zoomSdk.addEventListener('onMessage', (event) => {
  if (event.command === 'show-nametag') {
    document.getElementById('name').textContent = event.name;
  }
});
```

To take the overlay out of view, call `await zoomSdk.clearWebView()`. The webview is hidden and the app keeps running.